`disable_parallel_tool_use`, image presence and thinking parameters are all tied to the messages level of the Claude API prompt cache. Changing `disable_parallel_tool_use` invalidates the messages cache, and so does going from images absent to images present or the reverse. A change in thinking parameters always invalidates the messages cache and can reach further: on models that render the thinking configuration ahead of the tools and system prompt, the tool and system caches are invalidated as well.